**One exit condition for both kinds of stream?**

*I'm writing a shared Python `read_stream()` function for Claude Managed Agents previews. It will handle session streams and subagent thread streams. Can both break on the same idle event?*

Make the exit event a parameter, because the two loops end on different event types in Claude Managed Agents (beta). A loop over the session-level stream breaks on `session.status_idle`. A loop over a session thread stream breaks on `session.thread_status_idle`, the event emitted when that thread's turn completes and the thread goes idle.

```python
def read_stream(stream, idle_type):
    for event in stream:
        if event.type == idle_type:
            break
```

Pass `"session.status_idle"` for the session-level connection and `"session.thread_status_idle"` for a thread connection. The handling of `event_start`, `event_delta` and `agent.message` can be shared between them.